**Why labeling every project may not cover all spend**

Even with a cost code on every claude.ai project, part of a Claude Enterprise organization's usage can fall outside those labels. One reason is that some usage has no project. Another is that the labels count only in some Claude products, and only for usage that takes place within the labeled project. Plan chargebacks around these limits of project tags, whose Admin API is in beta.